**Q: I'm writing my first traceability file for an MCP SEP. What does the YAML look like?**

MCP's SEP-2484 (created 2026-03-27) uses three top-level keys: `sep` for the SEP number, `spec_url` for the link into the specification, and a `requirements` list. A requirement that is tested pairs a `check` identifier with its `text`. One that is not tested has `text` and an `excluded` reason instead, and can add an `issue` link:

```yaml
sep: 1234
spec_url: https://modelcontextprotocol.io/specification/draft/section#anchor
requirements:
  - check: sep-1234-foo-present
    text: "MUST include `foo` in the response"
  - text: "MUST retry on 503"
    excluded: "Requires fault injection; not currently supported by framework"
    issue: https://github.com/modelcontextprotocol/conformance/issues/N
```

The file belongs in the MCP conformance repository and is named `sep-NNNN.yaml` after the SEP, so this example would be `sep-1234.yaml`.